**Q: We already have an analytics tool and error logging. What does Fullstory claim to add for Claude?**

Fullstory's argument, made in its Claude marketplace listing, is that each of those leaves a gap. Analytics tools give you numbers, and error logs only catch code exceptions. Fullstory says it shows what users actually experienced, including silent failures, meaning breakages that never threw an error. The listing illustrates the difference with an example: "conversion dropped 12%" becomes "the coupon field fails 5x more for logged-out users." The first statement reports a number, while the second names a specific failure and the group of users it hits harder. Those figures are an illustration in the listing.